The statistical-analysis skill in Anthropic's Data Analyst plugin checks for seasonality, meaning periodic patterns, in a set order. Step one is to plot the raw time series, since visual inspection comes first. Step two computes day-of-week averages to see whether a clear weekly pattern exists. Step three computes month-of-year averages to look for an annual cycle. The fourth item is a rule: when comparing periods, always use year-over-year (YoY) or same-period comparisons so that trend is not conflated with seasonality.